Unattended jobs that publish plugins to a Claude Enterprise organization face two sources of uncertainty. First, the SDK may resend an upload that failed without your code asking it to. Second, a server-side failure can be reported even though the plugin now exists. A job should therefore check whether its upload was stored instead of assuming that nothing happened. In the Plugins API this rule covers every `5xx` response from `POST /v1/organizations/plugins` except `503` `registration_pending`, where the plugin is known to have been created and the request must not be resent.